Getting from a user's request to a working explorer in the default browser takes Claude through a fixed order. The request determines the playground type, the type determines which file to load from `templates/`, and that template guides the build, with the nearest one adapted when no template suits the topic cleanly. Once the HTML file is written, Claude runs `open <filename>.html`. This four-step procedure belongs to the `playground` skill in Anthropic's claude-plugins-official repository.